**What do I get to choose when I set up a smart report in Claude Enterprise? I'd like to look at the whole last quarter.**

One report can't span a quarter, because the time range is limited to the last 28 days at most. Besides the time range, the scope includes a team, one or more products, the focus areas for the analysis, and any custom questions you want Claude to answer as it analyzes the transcripts. The product choices are chat, Claude Code, Claude Cowork, and the unified chat and Cowork experience. To set the scope you need to be a Primary Owner, Owner or Admin, or hold a custom role with analytics view access. If your organization uses zero data retention for Claude Code, reports leave Claude Code out.